An unmatched `state` has a narrow definition in sign-up from a connector (signing in with Claude, beta, on Claude Platform). The value that returns from your sign-in request to `auth.claude.com` is unmatched only if two lookups both fail: it corresponds to no Claude authorization request that you saved, and to no flow that your own product started. When both fail, redirect to an error page on your site, not to Claude's `redirect_uri`. A missing or wrong `iss` gets the same treatment.